**Client registration for workload authorization grants**

Client registration is conditional: an administrator does it only if the authorization server requires a client for workload authorization grants from a self-hosted Claude Managed Agents deployment. The client uses `private_key_jwt` under the deployment's key set, has an ID other than the deployment's issuer URL, and is allowed only the JWT bearer grant type. In its assertion, `aud` is the authorization server's issuer URL and `exp` is 150 seconds after `iat`. Each `jti` is accepted once.